The bucket's KMS key in Enterprise Frontier Safeguards customer-owned storage on Amazon S3 (beta) is the bucket's default encryption key, so it encrypts what Anthropic writes there. It is separate from the customer-managed key that you attach to a workspace. The setup file from the Claude Console creates it as a single-region key in the bucket's AWS account and region, with rotation on. Your account administers the key, and its policy names neither Anthropic nor the IAM roles Anthropic assumes.